# Code review: strings that break a Claude Code mod

This review covers values built in a mod's hooks module, the JavaScript entry point that exports `register(on, options)`.

```js
const paneName = 'build status!';
const rowId = 'row.' + jobTitle;
const dropReason = 'Blocked. Full log: ' + log;
const href = baseUrl + '?q=' + encodeURIComponent(log);
```

**`paneName` and `rowId`.** Neither is valid, because of the space, the `!`, and the dot. Pane names, command names, tool names, subagent type names, a placed row's `id`, and a backdrop's `scene` accept only letters, digits, `_`, and `-`, with a maximum of 64 characters. `build-status` works.

**`dropReason`.** A hook's `drop` reason, like a `config.set` `deny` reason, is limited to 4,096 characters. On Claude Code v2.1.292 or later the tail is cut and the drop or deny still takes effect. Earlier versions make the hook fail instead. Shorten the log and put the key words first.

**`href`.** If this reaches a `Link` at more than 2,048 characters, the `ui.render` hook that returned it fails. A ceiling of 10,000 characters, with the same failure, applies to a `Code`'s `language` or `path`, a `Select` option's `value`, and a `Client`'s `module`.

**File structure.** The snippet is flat, so scope depth is fine. One file of a hooks module may nest scopes, such as functions, blocks, and loops, 2,000 deep.

**Tests.** Add cases for long logs in a file ending in `.test.ts`. Under `claude plugin test`, each test gets 5 seconds unless it sets `timeoutMs`.